**Q: I'm a product manager, not much of a programmer. Is Anthropic's Agent SDK Workshop going to be over my head? I assume I'd be writing Python the whole time.**

You won't need to write code. The Agent SDK Workshop, in the anthropics/agent-sdk-workshop repository, is a set of hands-on materials for building production agents with the Claude Agent SDK for Python. The work you do consists of flipping switches, picking from lists of components and writing prompts, and the SDK handles the rest. You will still use a terminal to clone the repository, install its dependencies and run the exercises, and you will edit configuration files. Python has to be installed because the workshop runs on it, but writing Python programs is not part of the requirement.